At a logistics company, the platform lead, Hannah, runs the engineering team's repositories on a GitHub installation that the company hosts itself rather than on github.com. Her developers want to hand off tasks that keep running after they shut their laptops, and she assumed their setup would be ruled out.

It is supported. Claude Code cloud sessions, which run on cloud infrastructure and can be checked or steered from any device, need GitHub for pull request creation and for repository cloning in Anthropic-hosted environments. Self-hosted GitHub Enterprise Server instances are supported for Team and Enterprise plans.

Hannah's first check is therefore the company's plan. On Enterprise, each developer also needs a seat that includes Claude Code. If custom roles govern access, a developer needs a role with the cloud sessions permission to start sessions on Anthropic's infrastructure, which an Owner adds at **Organization settings > Roles**.